An observability engineer charts Claude Code telemetry and has been converting text values to numbers before graphing request data. She also wants to see why responses ended and how `@`-mentions resolve.

Claude Code 2.1.122 changed its OpenTelemetry output so that numeric attributes on `api_request` and `api_error` log events are emitted as numbers, not strings. The same release added a `claude_code.at_mention` log event for `@`-mention resolution.

The earlier release 2.1.121 had already extended LLM request spans with three additions: `stop_reason`, `gen_ai.response.finish_reasons` and `user_system_prompt`. The last one is gated behind `OTEL_LOG_USER_PROMPTS`, so it depends on that setting. On 2.1.122 or later, she can drop the string conversion for those two log events and use the new event and span fields.